**Saw "This write was blocked because the path is spelled in a form that cannot be safely resolved" in Claude Code. Do I need to fix something?**

Usually you don't. The error comes from the worktree-isolation guard, which keeps writes in a worktree-isolated session or subagent from reaching the shared checkout. Claude addressed a file through a spelling the guard couldn't resolve to one verifiable location. The message gives examples: a symlink storing a raw dot segment, a network-share or device-namespace shape, or an unreadable ancestor directory. The full text goes to Claude as a tool error, and Claude retries with the direct, symlink-free path. If the same file keeps getting blocked, ask Claude to edit it by its real path instead of through a link.